**Our monitoring only alerts on API errors. Would it catch a case where a strict tool call goes missing from the response?**

It can miss that case. On models later than Claude 5.5, a Claude API response with `strict: true` tools can contain fewer tool calls than you expect, and no error comes with it.

Two situations can lead there. In one, a call didn't match its schema. In the other, a call named a client tool that isn't in the request. If your agent depends on a particular call, check the returned `tool_use` blocks for it instead of treating the absence of an error as proof that it is there. In rare cases, the response stops with `schema_enforcement_failed`; discard that response and run none of its calls. Claude 5.5 and earlier models have separate structured outputs guidance.